# Troubleshooting: `events/subscribe` fails on the first webhook subscription

This entry covers webhook delivery in the Model Context Protocol (MCP) Events extension as accepted in SEP-3415 (created 2026-10-05, status Final). In webhook mode a client registers a callback URL with `events/subscribe`. One way for the server to confirm that the endpoint wants deliveries is a verification challenge: a signed POST carrying a nonce that the endpoint echoes in a `2xx` body.

**The call returns `InvalidParams`.** Check the scheme of `delivery.url`. Callback URLs MUST use `https://`, and servers MUST reject anything else, since event payloads and the `delivery.secret` would otherwise travel in cleartext.

**The call returns `CallbackEndpointError`.** Read `data.reason`:

| `data.reason` | Meaning |
| - | - |
| `challenge_failed` | The endpoint was reached but did not echo the challenge. |
| `connection_refused`, `timeout`, `tls_error` | The endpoint was unreachable. |

**The receiver cannot find a secret for the subscription.** On a first subscribe, the challenge is sent while `events/subscribe` is still in progress, so the `id` in the `X-MCP-Subscription-Id` header is one the receiver has never been given. A lookup by `id` finds nothing. The receiver instead tests the signature against registered secrets that have no `id` associated yet, and echoes the nonce only when one verifies. It MAY record the `id` against that secret immediately, before the subscribe response reaches it.

**The receiver returned an error status, expecting a retry.** The retryable-status guidance for ordinary event delivery does not cover this challenge. The answer is due within the `events/subscribe` call, and any non-`2xx` response fails that call with `CallbackEndpointError`.